**Giving a slow marketplace clone more time**

A big repository or a slow network can keep Claude Code from cloning a plugin marketplace (its catalog of plugins) within the default 120 seconds. You can extend the limit with a value in milliseconds, so `300000` means 300 seconds. Set it, then run the add or update again from that same shell. The setting is the environment variable `CLAUDE_CODE_PLUGIN_GIT_TIMEOUT_MS`.

```bash
# Bash or Zsh
export CLAUDE_CODE_PLUGIN_GIT_TIMEOUT_MS=300000
```

```powershell
# PowerShell
$env:CLAUDE_CODE_PLUGIN_GIT_TIMEOUT_MS = "300000"
```